The `openURL` command path in Zoom Virtual Agent integrations is to be treated as legacy/deprecated, according to the Virtual Agent 5-Minute Runbook in the Zoom plugin (partner-built folder of Anthropic's anthropics/knowledge-work-plugins repository). The runbook prefers DOM links or `window.open` in its place. This guidance is part of the runbook's fifth step, "Drift Check".